**Starting a review with the Optibot Code Review plugin**

*Q: I'm pretty new to Claude Code plugins. Do I need to memorize special commands to get Optibot to look at my code?*

You don't. The Optibot Code Review plugin is used by asking Claude in natural language. Its listing suggests prompts like these:

- "review my changes with optibot"
- "use optibot to compare my branch against main"
- "run optibot review on this diff file"

The three prompts line up with the plugin's three review modes. The first fits uncommitted local changes, the second compares your working branch with a base branch (here `main`), and the third points Optibot at a standalone diff file, which records a set of code changes.